**I look after the cluster, and the app team wants the `cma-egress` proxy for self-hosted Claude Managed Agents. What has to happen on my side of the fence before they install it?**

Check whether any of three situations describes your Kubernetes cluster, and handle it before the egress gateway goes in:

- **Azure Kubernetes Service (AKS):** The cluster must meet the AKS requirements for `gateway` mode.
- **Node-level DNS:** Disable it on the sandbox nodes. A sandbox that can reach it fails its startup checks.
- **Network policies of your own that allow cluster DNS:** Exclude the sandboxes from those policies.

The gateway is the proxy that becomes the sandboxes' only path to the internet once it's on.